A veterinary clinic's appointment tool pipes the output of the `ant` CLI, Anthropic's command-line client for the Claude API, straight into another program. On an older build machine, a failed lookup pushes a sentence of error text down the pipe. On the developer's laptop, the same failure leaves the pipe clean and the sentence shows up on screen.

The installed `ant` version explains the difference. When a request fails, `ant` writes the method, URL and status to stderr. The error message joins them on stderr from `ant` 2.17.0. Versions before 2.17.0 wrote that message to stdout, which is the stream that a pipe reads.

Running the installer again upgrades the build machine. Ending the command with `sh -s X.Y.Z` pins a chosen version on both machines.

```sh
curl -fsSL https://platform.claude.com/install/ant.sh | sh
```